**Common mistakes listed by the command-development skill**

The command-development skill, part of the plugin-dev plugin in the anthropics/claude-plugins-official repository, lists four common mistakes to avoid when writing Claude Code plugin commands. They are using relative paths instead of `${CLAUDE_PLUGIN_ROOT}` (the environment variable that gives a portable path to the plugin), forgetting to allow required tools, not validating inputs, and hardcoding plugin paths. Each mistake is shown with a faulty snippet next to an improved one.